**Our integration logs `id` from the response when we delete a Claude Tag Slack channel. That's still the field to use, isn't it?**

Switch to `slack_channel_id`. In the `BetaClaudeTagDeletedSlackChannel` object, the confirmation returned by the beta Claude API endpoint `DELETE /v1/organizations/claude_tag/slack_channels/{id}`, the `id` field is deprecated.

The change won't alter what you log: `slack_channel_id` always has the same value as `id`, namely the removed channel's identifier starting with `slch_`. Both fields appear in the response next to `type: "slack_channel_deleted"`. The deprecation concerns the response field. The path parameter in the request URL is still named `id` and still takes the `slch_` identifier.